**Pairing session: two developers plan a product-manual helper on the Claude Java SDK**

Priya had sketched an assistant on `claude-opus-5-6` that answers questions about a PDF manual and calls one tool. Tomas went through the sketch with her.

He asked first how the manual would reach Claude. Priya said it was published on the web, so `DocumentBlockParam.builder()` would get a `UrlPdfSource`. For drafts that existed only as local files, she would base64-encode them and write `.source(Base64PdfSource.builder().data(base64String).build())`. The title, she noted, was optional.

```java
DocumentBlockParam manual = DocumentBlockParam.builder()
    .source(UrlPdfSource.builder().url("https://...").build())
    .title("My Document")
    .build();
```

Tomas moved to prompt caching. Priya believed that the cache marker, `CacheControlEphemeral`, attached only to `TextBlockParam`. He corrected her: `.cacheControl(CacheControlEphemeral)` also exists on `Tool.builder()` and at the top level of `MessageCreateParams.Builder`. She then asked how long an entry lives. He showed her the optional `.ttl(...)` setting, with its two constants `TTL_5M` and `TTL_1H` under `CacheControlEphemeral.Ttl`.

```java
CacheControlEphemeral marker = CacheControlEphemeral.builder()
    .ttl(CacheControlEphemeral.Ttl.TTL_5M)   // or TTL_1H
    .build();
```

Her last concern was users pasting very long questions. Tomas suggested counting input tokens before sending, with `countTokens` on `client.messages()` and a params class imported from `com.anthropic.models.messages.MessageCountTokensParams`.

```java
long tokens = client.messages().countTokens(
    MessageCountTokensParams.builder()
        .model("claude-opus-5-6")
        .addUserMessage(question)
        .build()
).inputTokens();
```

Priya decided to compare that `long` with a limit of her own choosing and ask the user to shorten anything above it.